Content and history part ways once a file is deleted in Anthropic's Compliance API: the content is gone, while the file's activity records stay in the Activity Feed throughout the 6-year retention window. Those records are what an integration consults after a 404 on a `claude_file_...` ID. The exception is an ID taken from `generated_files`, which is resolved through its chat. For all other `claude_file_...` IDs, the activity types to reconcile against are `claude_file_deleted` and `claude_file_uploaded`.